**Q: Can anybody with a link to a GitHub repo list that plugin in Anthropic's directory, or does the portal verify that you work on it?**

The portal verifies your access. The developer portal at claude.ai/directory/manage asks GitHub whether your connected GitHub account can push to the plugin's repository, and it does so before each of five actions: creating a submission, submitting it, publishing the plugin, relisting it, and turning on auto-publish. If the portal can't confirm push access, the action stops and you see a message saying either that GitHub isn't connected for this Claude organization or that the connected account can't push to the repository. Having only read access to the repository isn't enough for any of those five actions.